# Spend limits in the Claude API: scope, period and upsert

A spend limit is a cap on metered spend for one scope and one period. The Claude API's Set Spend Limit method, part of the beta organization API, creates or replaces such a cap through `POST /v1/organizations/spend_limits`.

**Scope** answers the question of what the cap applies to. The `scope` body parameter takes one of three shapes:

- `{"type": "user", "user_id": ...}` selects a single member of the organization.
- `{"type": "organization"}` selects the organization and needs no ID field.
- `{"type": "workspace", "workspace_id": ...}` selects one workspace of a Claude Console organization.

Both `user_id` and `workspace_id` are tagged IDs, such as `user_01WxYzAbCdEfGhJkMnPqRsTu` for a member.

Which shapes are available depends on the kind of organization. A Claude Enterprise organization sets `user` limits. A Claude Console organization sets `organization` and `workspace` limits, and setting those two is in an early access preview. Any other pairing of organization type and scope returns HTTP 400.

**Period** is the time window of the cap. The `period` parameter is optional and accepts `"daily"`, `"weekly"` or `"monthly"`. The `organization` and `workspace` limits of a Claude Console organization are monthly.

Scope and period together form the key of a limit. Set Spend Limit is an upsert, meaning one call that either inserts a new record or updates the existing one, and it is keyed on (scope, period). If a member already has a weekly limit and another request arrives for the same member with `"period": "weekly"`, the existing limit is overwritten in place. A request for that member with `"period": "daily"` has a different key, so it addresses a separate limit.